Mei's build produces a finished page for a garden-plot planner, and her tool already names the address where that page should be found. When the AI host asks for the page, though, her TypeScript server has nothing registered to answer with.

The missing piece is `registerAppResource`, an MCP Apps helper that serves the bundled HTML when the host requests the UI resource over the Model Context Protocol:

```typescript
import {
  registerAppResource,
  RESOURCE_MIME_TYPE,
} from "@modelcontextprotocol/ext-apps/server";
import fs from "node:fs/promises";
import path from "node:path";

registerAppResource(
  server,
  resourceUri,
  resourceUri,
  { mimeType: RESOURCE_MIME_TYPE },
  async () => {
    const html = await fs.readFile(
      path.join(import.meta.dirname, "dist", "mcp-app.html"),
      "utf-8",
    );
    return {
      contents: [
        { uri: resourceUri, mimeType: RESOURCE_MIME_TYPE, text: html },
      ],
    };
  },
);
```

`server` is her `McpServer`, and `resourceUri` is the same `ui://` address that her tool lists in `_meta.ui.resourceUri`. The async handler reads `dist/mcp-app.html` as utf-8 and returns it in `contents`, along with the URI and MIME type.